Managing Claude Managed Agents memory stores (public beta collections of cross-session text documents) after creation means fetching one, changing it, enumerating them, removing one or retiring one. Those tasks map to `retrieve`, `update`, `list`, `delete` and `archive`. To bound a listing by creation time, a developer passes `created_at_gte` for the lower limit and `created_at_lte` for the upper limit. The filter that covers archived stores is `include_archived`.